A smart-home assistant built on Claude Haiku 5.5 has grown to 27 tools, covering locks, lights, thermostats, weather lookups and more. The developer wants every tool's input held to its schema, and plans to switch that on for all of them at once.

The feature he wants is strict tool use, part of structured outputs on Claude Platform, enabled by setting `strict: true` on a tool. On Claude Mythos Preview and models with a version number of 5.5 or lower, one request can include at most 20 tools with `strict: true`. Non-strict tools don't count toward that limit.

He can therefore mark up to 20 tools strict, perhaps those that control devices, and leave the other seven non-strict. The strict ones share two more caps on Claude Haiku 5.5: 24 optional parameters and 16 union-type parameters, each totaled across all strict schemas in the request.